For a seminar paper, a business school student wants to explain why some older companies were ready for AI sooner than others. Cox Communications president Mark Greatrex gave his company's account in Anthropic's Q&A of June 25, 2026. When he arrived as chief marketing and sales officer, he said, Cox had a big focus on data, on marketing and sales science, and on ROI (return on investment). The company then applied machine learning in three areas: network management, real-time decisioning for revenue growth, and retention. According to Greatrex, that work "built the capability to embrace AI early." The student can present it as two stages, a data and ROI focus followed by applied machine learning, and attribute the sequence to Greatrex.